**`pause_turn` means the agent failed, right? I've been treating anything but `end_turn` as an error.**

No. With server-side tools in the Messages API, `pause_turn` is a checkpoint after a batch of tool iterations. The Claude Cookbook's agentic search loop (Anthropic Python SDK) calls the API again on both `pause_turn` and `max_tokens`. It finishes on `end_turn` by joining the text blocks into the final answer. Any other stop reason raises a `RuntimeError`, and so does running past `max_turns`, which defaults to 100 in that harness.

```python
for turn in range(max_turns):
    with client.beta.messages.stream(**request) as stream:
        response = stream.get_final_message()
    # ... append response.content to messages as an assistant turn ...
    if response.stop_reason == "end_turn":
        final_text = "".join(
            b.text for b in response.content if getattr(b, "type", "") == "text"
        )
        return {"text": final_text}
    if response.stop_reason not in ("pause_turn", "max_tokens"):
        raise RuntimeError(f"unexpected stop_reason={response.stop_reason}")
raise RuntimeError(f"did not finish within {max_turns} turns")
```